# Migration checklist: from the `ant` worker to Claude Models on Google Cloud

A team that already runs a self-hosted sandbox for Claude Managed Agents (beta) through the Claude API has an environment key, the `ant` CLI on the worker host, and a running `ant beta:worker poll` process. On Claude Models on Google Cloud (Anthropic managed), that worker-side setup is replaced. The worker is the process on your infrastructure that claims queued sessions and runs their tool calls.

**Remove**

- [ ] The environment key. Keys generated in the Claude Console don't work on this platform, so there is no key-generation step.
- [ ] The `ant` installation on the worker host and the command that starts the `ant` worker.
- [ ] The Claude API key in the scripts on your own machine. Those calls use the platform's credentials now.

**Add**

- [ ] A worker that you write yourself, since you don't run a prebuilt one here. It calls the Environments Work endpoints directly and authenticates with Google Cloud credentials.
- [ ] A grant of `roles/claude.user` on the project for the worker's Google Cloud identity. The role contains every permission that a worker needs.
- [ ] Protection for those credentials, so that tool calls can't reach them.
- [ ] The environment ID, passed to your worker when you start it.
- [ ] A worker ID that no other worker shares, sent unchanged in the `Anthropic-Worker-ID` header on each poll for work. A worker that omits the header isn't counted in `workers_polling`, the statistic that confirms a connection.

**Keep**

- [ ] The `ant` CLI or the SDK on your own machine, where you read queue stats and create sessions.